**Decision Guide: Narrow Zoom Scopes for Webinar Tokens and SIP Dialing**

Some of Zoom's classic OAuth scopes (named permissions tied to specific APIs) are associated with exactly one webinar API. This guide draws on the classic scopes reference in the partner-built Zoom plugin's oauth skill, part of Anthropic's knowledge-work-plugins repository. Start from the item that the app has to fetch.

**If the app needs a join token for live streaming,** the API is Get a webinar's join token for live streaming. It is listed under `webinar_token:read:live_streaming` and under `webinar_token:read:admin:live_streaming`, and both are described as "View live streaming webinar token information".

**If the app needs a join token for local recording,** the API is Get a webinar's join token for local recording. Choose `webinar_token:read:local_recording` to view a user's local recording webinar token information. Choose `webinar_token:read:admin:local_recording` to view that information for an account's users.

**If the app needs an archive token,** the API is Get a webinar's archive token for local archiving. Its scope is `webinar_token:read:admin:local_archiving`, described as "View local archiving webinar token information". There is no user-level choice to make here, because the reference lists this scope only in its admin form.

**If the app needs a SIP dial address,** the API is Get a webinar SIP URI with passcode. Both `webinar:write:sip_dialing` and `webinar:write:admin:sip_dialing` list it, under the shared description "Get CRC dial string with passcode". The naming differs from the three cases above: these scopes begin with `webinar:write` rather than `webinar_token:read`, even though their single API is a Get.